**Were the images, fonts and media in a connector skill checked?**

Not necessarily. When a skill delivered to Claude Code by a Model Context Protocol (MCP) connector bundles a PDF, an SVG, PNG, JPEG, GIF, BMP or ICO image, a WOFF, WOFF2, TTF or EOT font, an MP3, WAV, MP4, AVI or MOV recording, or a common dependency lock file, those items may be passed over. They make up the list of files that can be skipped by Anthropic's security scanning for MCP skills, which covers skills from some connectors only.